A ceramicist runs a small TypeScript command from inside whichever folder holds the day's product shots, and it sends a picture to the Claude API for a shop listing. Knowing that `__dirname` is undefined in ES modules (ESM), her developer starts building a path from `import.meta.url`, then notices that it leads to the script's folder, where no photos live.

Nothing needs to be derived in this case. The image sits relative to the current working directory, the folder that the command is run from, so the bare relative path does the job:

```typescript
import fs from "fs";

const imageData = fs.readFileSync("./sample.png").toString("base64");
```

The other technique, `const here = path.dirname(fileURLToPath(import.meta.url))`, is meant for script-relative paths, such as a file shipped next to the code. Neither case should use `__dirname` or `__filename`: in ESM they throw a `ReferenceError` at runtime.